A support engineer and a designer each ask Claude for code changes in the same Slack channel. Fatima, who operates the company's own machines for these tasks, notices both jobs running on one worker, although she understood that different people's work is kept apart.

In Claude Code self-hosted environments (public beta on Team and Enterprise plans, off by default), a runner, the process that executes sessions, locks to one owner. For a session a user starts, the owner is that user's account. Claude Tag channel sessions run with no user account attached, so their owner is the Claude Tag agent that started them, whoever sent the Slack message.

A runner locked to that agent therefore serves sessions from different people when it runs with `--capacity` above one, or with a positive `--drain-grace-sec`, the time it keeps polling after its sessions finish. Fatima should check those two flags.